**Getting the findings an automatic re-review skipped**

Suppose a push-triggered review on a GitHub pull request says that some findings were not posted, and the author wants to see them before merging. Those can be issues in code that hasn't changed since the last review, minor nits, or bugs that existed before the pull request. The fix is to ask Claude Code Review for a review of the entire pull request by starting a new top-level comment with `@claude review`, which requires write, maintain, or admin permission.